**`FoundryBackend.resource()` and five `RequestOptions` methods (Java)**

`resource()` on `FoundryBackend` replaces `getResource()` in v3 of the Anthropic Java SDK for Claude API version `2026-10-21`, and it returns an `Optional` where the old method returned the value or `null`.

```java
// v2
String resource = backend.getResource();

// v3
Optional<String> resource = backend.resource();
```

Five methods of `RequestOptions` went through the same double change of name and return type: `responseValidation()`, `timeout()`, `followRedirects()`, `fallbackState()`, and `openTelemetry()`. Their v2 names started with `get`, as in `getTimeout()`.